A release engineer at a travel agency is tired of changing the support center's flows by hand. She wants her deployment script to bring in a new version, make it live and remove the old one in Zoom Contact Center.

These operations fall under the classic OAuth scope `contact_center_flow:write:admin`, a named permission that her app requests from Zoom. The Zoom plugin for Claude lists six associated APIs for it in the classic scopes reference of its oauth skill:

- Edit a flow
- Import a flow
- Publish a flow
- Delete a flow
- Add flow entry points
- Remove flow entry points

Her script maps onto that list directly. It imports the new flow, publishes it, adds or removes entry points where needed, and deletes the retired flow, all under `contact_center_flow:write:admin`.